**Q: I've got an Admin API key, so I assumed I could use it to change a service account's description on the Claude API. Is that the right credential?**

No. The Claude API's Update Service Account endpoint, `POST /v1/organizations/service_accounts/{service_account_id}`, does not accept Admin API keys. It requires an OAuth access token carrying the `org:admin` scope, and there are two ways to get one. You can sign in from the command line:

```bash
ant auth login --scope org:admin
```

Alternatively, the token can come from a workload identity federation (WIF) rule. Pass it as a Bearer token in the `Authorization` header. One extra condition applies to role changes: setting `organization_role` to `admin` may need an interactive credential, meaning a user OAuth token or a Console session.